`<scratch directory>/.claude-science/jobs/` on a cluster or server holds one folder per job run by the standalone Claude Science app. It's where to find results of a job that was still running when app access ended, and files over about 100 MB that stayed on the machine. Common scratch locations are `$SCRATCH`, `$WORK`, `/scratch/$USER`, `~/scratch`, and `~/.claude-science-scratch`. After the job finishes, log in and list the folders, most recently changed first:

```
ls -lt <scratch directory>/.claude-science/jobs/
```

Then copy what you need from the job's folder.